# One catalog, two agents: the design of ACME Mobile

Anthropic's repository anthropics/commerce-agents includes a demo carrier called ACME Mobile under `examples/telecom`. It is built on fixture data and runs both the shopping agent and the merchant agent over one carrier catalog.

The customer surface is the storefront. It compares plans in a matrix and answers upgrade questions from the signed-in account. Before a plan goes in the cart, it shows that plan's service facts, and it also stages checkout. The operator surface is the portal, which reads churn and shows the subscriber base per plan. The portal stages plan price moves that state how many lines they touch, and those moves are applied from the preview card.

Two mock backends support these surfaces. `MockTelecom`, defined in `api/mock_telecom.py`, is the `StorefrontBackend` over the fixtures. Its `get_account_context` supplies upgrade eligibility, trade-in and bill, which the agent reads every turn. Its `get_disclosure` supplies the service facts behind `present_disclosure`.

`MockTelecomMerchant`, defined in `api/mock_merchant.py`, is the `MerchantBackend`, and it sits over the same `MockTelecom`. Changes that the merchant side applies write back to the storefront. The class gives the `stock` field a telecom meaning: a plan's `stock` is its active lines. Both `stage_price_update` and `stage_promotion` put that count in `guardrail_notes`. An attempt to restock a plan raises `ChangeNotApplicable`.